Inside a Modal Sandbox in the claude-quickstarts self-hosted sandbox demo, the Anthropic client authenticates with a sessions token that is scoped to a single session. That token comes from the environment variable `ANTHROPIC_WORK_SECRET`, from which it is decoded before the client is built. With the client ready, the claimed work item is serviced through `handle_item()`:

```python
client.beta.environments.work.worker(...).handle_item()
```

The script that performs these three steps (decode the token, build the client, call `handle_item()`) is `sandbox_runner.py`, in `managed-agents/self-hosted-sandboxes/modal`.